**Setting a user's department and cost center for Claude smart reports**

To record that a member belongs to the "Finance" department and cost center "CC-1234", so that smart reports on a Claude Enterprise plan can filter on those values, send both through SCIM. No new request format is needed, because user creation and updates work as before with the two attributes added.

```
{
  "schemas": ["urn:ietf:params:scim:api:messages:2.0:PatchOp"],
  "Operations": [
    { "op": "replace", "path": "urn:ietf:params:scim:schemas:extension:enterprise:2.0:User:department", "value": "Finance" },
    { "op": "replace", "path": "urn:ietf:params:scim:schemas:extension:enterprise:2.0:User:costCenter", "value": "CC-1234" }
  ]
}
```

This body is a SCIM PATCH request, identified by the `PatchOp` schema.